The install finished without complaint, but typing `ant` in the terminal finds nothing. Zanele, who is writing a subtitle-cleanup tool for a film club, had installed Claude Platform's `ant` CLI from source, which requires Go 1.26.11 or later:

```bash
go install github.com/anthropics/anthropic-cli/v2/cmd/ant@latest
```

The likely cause is the binary's location. `go install` puts it in `$(go env GOPATH)/bin`, and her shell only finds it by name if that directory is on `PATH`, the list of places searched for commands. If it isn't there yet, this line adds it:

```bash
export PATH="$PATH:$(go env GOPATH)/bin"
```

With the directory on `PATH`, she can run `ant auth login` and sign in to call the Claude API from her computer.